`aws-external-anthropic.$AWS_REGION.api.aws` is the host used to create a telemetry destination on Claude Platform on AWS. It is regional, with the AWS region filled in from `$AWS_REGION`, and it takes the place of `api.anthropic.com`. The path stays `/v1/organizations/telemetry_destinations`, and a POST to it registers an OpenTelemetry destination (an OTLP/HTTP collector endpoint) for the organization.

```
POST https://aws-external-anthropic.$AWS_REGION.api.aws/v1/organizations/telemetry_destinations
```